An operations director rolled out Cowork to her back-office staff and now wants a database table showing, per person, how much they use it and how often files get edited. Her developer needs the column names.

They come from `cowork_metrics` in the Claude API's List User Activity endpoint (`GET /v1/organizations/analytics/users`), available on a Claude Enterprise plan with a `read:analytics` API key. The object holds one user's Cowork activity, and the example response shows seventeen fields:

- Volume: `action_count`, `message_count`, `dispatch_turn_count`, `distinct_session_count`, `artifacts_created_count`
- File edits: `file_edit_count`, `sessions_with_file_edits_count`, `edit_tool_count`, `multi_edit_tool_count`, `notebook_edit_tool_count`, `write_tool_count`
- Connectors: `connectors_used_count`, `distinct_connectors_used_count`
- Plugins: `plugins_used_count`, `distinct_plugins_used_count`
- Skills: `skills_used_count`, `distinct_skills_used_count`

Cowork activity recorded while a member had Chat and Cowork unified (Cowork's features inside claude.ai chat) turned on is reported in `chat_cowork_unified_metrics.sessions`.